**`409` versus `400` among Claude Tag domain errors**

`domain_already_exists` is the single domain error in the Claude Tag API that uses status `409`. Domain errors answer requests that change a Bundle's domain entries, and the rest of them use `400`:

- `domain_read_only`
- `domain_limit_exceeded`
- `credential_host_restricted` on a domain entry

The code itself can be found in `error.details.error_code`. The Claude Tag API is a beta for Claude Enterprise organizations.